Welcoming new users, downloading recordings, tracking attendance, updating meeting status and informing a calendar service are the sample tasks an app performs in response to Zoom WebSocket events. `sendWelcomeEmail` runs on `user.created`, `trackAttendance` on `meeting.participant_joined` and `notifyCalendarService` on `meeting.created`. `updateMeetingStatus` receives `'in_progress'` on `meeting.started` and `'completed'` on `meeting.ended`, where `calculateAttendance` also runs. Downloads work like this:

```javascript
'recording.completed': (payload) => {
  console.log(`Recording ready: ${payload.object.topic}`);
  downloadRecordings(payload.object.recording_files);
},
```

These pairings form the handler example in the WebSockets event reference of the Zoom plugin for Claude.